**Q: Hitting GET /v1/files/{file_id} gives me information about the file instead of the file itself. How do I get the contents with the Anthropic TypeScript SDK?**

That path is the metadata endpoint, which the SDK exposes as `client.files.retrieveMetadata` and types as `FileMetadata`. The content lives at the same path with `/content` added, and the method for it is `client.files.download`, which returns a `Response`.

```
client.files.download(fileID, { ...params }) -> Response
// GET /v1/files/{file_id}/content
client.files.retrieveMetadata(fileID, { ...params }) -> FileMetadata
// GET /v1/files/{file_id}
```

Each takes the file ID first and a parameters object second. The metadata method's full name is `retrieveMetadata`, not plain `retrieve`.